**Q: Filling out the Prerequisites & Setup part of my claude-cookbooks notebook. What goes there?**

The cookbook-audit skill in anthropics/claude-cookbooks, which reviewers apply to Anthropic Cookbook notebooks, makes Prerequisites & Setup required and lists four items. Required Knowledge covers the technical skills needed. Required Tools covers the Python version and API keys, with links. Recommended covers optional background that helps. Setup is a step-by-step walkthrough with explanations. Three conventions apply to the setup steps: use `%%capture` for pip installs so their logs are suppressed, use `dotenv.load_dotenv()` rather than `os.environ`, and define a `MODEL` constant at the top. For example:

```python
dotenv.load_dotenv()
MODEL = "claude-opus-5-5"
```